**What happens to /loop tasks when a Claude Code session ends?**

*If I quit Claude Code, are my loops gone for good?*

Not necessarily. Tasks scheduled with `/loop`, the skill that re-runs a prompt on an interval, are scoped to the session and need it open to run. When you come back to that session with `--resume` or `--continue`, Claude Code restores the tasks that haven't expired. Some exceptions apply, so don't count on every task returning.

When a schedule has to survive independently of any session, `/loop` is the wrong tool. Pick one of these three instead:

- create a cloud scheduled task
- set up a Desktop scheduled task
- use GitHub Actions